**Q: So I was poking around the Anry listing and noticed a piece called anry-bootstrap. From the name I figured it's only for first-time setup. Am I reading that correctly?**

Setup is one of its topics, but only one. `anry-bootstrap` is a component of Anry, the Claude marketplace plugin by Flowganise Pty Ltd, and its description says to use it for any question about a site's revenue, conversions, paid ads performance, setup, or what visitors did. It is also meant for questions about how the site is found on Google. A third area is what AI assistants answer, and the description names four of them: ChatGPT, Perplexity, Google AI Mode and Claude. A question about conversions and a question about Perplexity's answers both fall within what `anry-bootstrap` is for.